`RTMS_MESSAGE_TYPE` is the Zoom RTMS enum that numbers the messages passed between client and server, and its lowest values cover handshakes. According to the data-types reference in the partner-built Zoom plugin for Claude, 0 is `UNDEFINED`, the default. The signaling handshake uses 1 `SIGNALING_HAND_SHAKE_REQ`, sent from client to server, and 2 `SIGNALING_HAND_SHAKE_RESP`, sent from server to client. The media handshake uses 3 `DATA_HAND_SHAKE_REQ` from the client and 4 `DATA_HAND_SHAKE_RESP` from the server.